**Snapping a photo of a houseplant**

Chiara wants gardeners to photograph a wilting plant from inside her plant-care app in Claude, record a voice note, and get advice for their spot. She asks what phones allow.

Her app is an MCP App, an interactive interface within Claude's conversation, and the answer depends on the platform. On Android, MCP Apps have no camera, microphone, or location access. On iOS, an app that requests the camera or the microphone in `_meta.ui.permissions` can use it after the user allows it.

One exception applies on iOS: a view that Claude allows to embed a site can't use either the camera or the microphone. If Chiara's view embeds a nursery's website with Claude's permission, photo and voice capture won't work in it. Her design has to handle a refusal in these cases.